**Briefing: "The Thinking Lever" at Code with Claude, San Francisco**

"The Thinking Lever" is a session from the San Francisco program of Code with Claude, Anthropic's event. Its subject is the amount of reasoning that Claude does on a task and the developer's part in choosing that amount.

**Premise.** Anthropic's description of the session opens with this claim: "Adaptive thinking and effort controls give developers a new decision: how much should Claude reason for a given task?" Two features are named as the origin of the decision, adaptive thinking and effort controls. The decision belongs to developers, Anthropic calls it new, and it is posed for a given task.

**Topics.** The session covers three things:

1. Thinking budgets.
2. Effort levels.
3. The tradeoffs involved, of which Anthropic names three: cost, latency and quality.

In everyday terms, cost is what the work is charged at, latency is how long one waits for a response, and quality is how good that response is. The session treats these three as quantities traded against one another in the choice of how much Claude should reason.

**Where it is listed.** The session has its own page on claude.com, at https://claude.com/code-with-claude/session/sf-the-thinking-lever, and that page carries a "Watch recording" link.